**aiplatform.googleapis.com**

`aiplatform.googleapis.com` is the service to enable in order to turn on the Agent Platform API, which a Google Cloud project needs before anyone can call Claude Models on Google Cloud (Google managed) from it. Point the gcloud CLI at the project first, then enable the service:

```bash
gcloud config set project YOUR-PROJECT-ID
gcloud services enable aiplatform.googleapis.com
```

Replace `YOUR-PROJECT-ID` with your project ID. This is done once per project, usually by an admin.